**Q: My Claude Managed Agents agent has to look things up online as part of its stated job. Is there one internet switch in the PHP SDK?**

There are two, one per web tool. `web_fetch` and `web_search` each have their own entry in the agent toolset's `configs` array, and `enabled: true` turns a tool on:

```php
configs: [
    BetaManagedAgentsWebFetchToolConfigParams::with(enabled: true),
    BetaManagedAgentsWebSearchToolConfigParams::with(enabled: true),
],
```

That array is an argument of `BetaManagedAgentsAgentToolset20260401Params::with()` in PHP SDK 1.0.0 or later; Managed Agents is in beta. Your case qualifies because the job as described needs the web. An agent for general-purpose or open-ended work keeps both entries at `enabled: false`, and its user should be told how to switch them on.